**Q: Installed by default vs. Required for Claude org plugins: what's the difference?**

The difference is whether members can switch the plugin off. Both are availability values that an Owner of a Claude Team or Enterprise organization sets under **Default access** in the plugin's row menu in **Organization settings**.

* **Installed by default**: the plugin is already installed for every member, and members can turn it off.
* **Required**: the plugin is installed and always on. Members can't turn it off or remove it.

Pick **Installed by default** when everyone should start with the plugin but can opt out, and pick **Required** when it has to stay on. Some menus show **Added by default** in place of **Installed by default**.